To get answers from the Claude API that point to the passages they draw on, enable citations for each document that should be citable. The switch works document by document in the Anthropic C# SDK: each `DocumentBlockParam` has its own `Citations` property. The value that enables the feature is a `CitationsConfigParam` whose `Enabled` property is `true`, written inside the document's object initializer.

```csharp
Citations = new CitationsConfigParam { Enabled = true },
```